An old team wiki at a ticket-resale marketplace lists Claude API speed options with prices and limits copied months ago. A new hire, asked to speed up the seller-messaging assistant, is about to paste those numbers into a proposal.

A latency lever's availability, parameters, limits and price should come from its current live documentation page, and any dollar figure from the current pricing page. Fetching the needed pages in one batch, alongside reading the assistant's code, beats fetching them one at a time. When a fetch fails, the proposal says so. Under Claude Code's `/claude-api latency-optimize` workflow, facts taken from the skill's own bundled reference for that lever, where one exists, are labeled "cached, not verified". Otherwise the proposal states no figures and sizes each change only as largest, medium or small. A bare list of options makes none of these claims and needs no fetch.